**Which Postgres privileges a Claude apps gateway needs**

A database administrator preparing PostgreSQL for a Claude apps gateway should give the gateway's role permission to create and alter tables on the schema it will use. The reason is that the gateway migrates its own schema: it does so when it boots and when it is upgraded. The role in question is the one the gateway connects as through `postgres_url`, the required field of the `store` block in `gateway.yaml`.